**Removing the session link from commit messages**

Hana, a release manager, builds changelogs from commit messages. Commits from Claude end with a line holding a session URL, and she has been stripping it with a script. Dropping `--configure-git` from the runner didn't make it go away.

The line is the `Claude-Session: <url>` trailer. On a Claude Code self-hosted runner, the process that executes cloud sessions on your infrastructure (public beta on Team and Enterprise plans), Claude Code instructs Claude to end its commit messages with this trailer with or without `--configure-git`.

To turn the instruction off, Hana's operator takes two steps:

1. Set `attribution.sessionUrl` to `false` in `~/.claude/settings.json` on the runner host.
2. Restart the runner.